Each time a pet owner submits a question, a veterinary clinic's Ruby background job calls `Anthropic::Client.new`, drafts a reply with Claude and discards the client. During code review, someone asks whether rebuilding it for every job matters.

It does, because of how the Anthropic Ruby SDK manages connections. Every `Anthropic::Client` instance owns a separate HTTP connection pool, which is a set of connections that its requests check out, with a default size of 99. A new client per job means a new pool per job. In most settings the recommendation is one client for the whole application:

```ruby
# Created once at startup
CLAUDE = Anthropic::Client.new

# Inside each job
message = CLAUDE.messages.create(
  max_tokens: 1024,
  messages: [{role: "user", content: "Draft a reply about kitten vaccinations."}],
  model: Anthropic::Model::CLAUDE_OPUS_5_6
)
```

Jobs on different threads can share the client, since it is threadsafe. If the workers fork, note that it is fork-safe only with no HTTP requests in flight.